After forty sessions, a tabletop campaign journal on iPad holds more text than Claude accepts in one prompt. The developer expected his "Trim older sessions" prompt to appear, since he handles `LanguageModelError.contextSizeExceeded`, but that branch never ran.

In Claude for Foundation Models, the beta Swift package for Apple's Foundation Models framework on the OS 27 betas, `.contextSizeExceeded` has only two triggers: HTTP 413, meaning the request is over the API's size limit, and an invalid request whose error message contains the word `context`. The usual prompt-too-long error is not mapped to it. That error arrives as a type the package doesn't make public, so only a general `catch` receives it:

```swift
do {
  let response = try await session.respond(to: prompt)
  print(response.content)
} catch let error as LanguageModelError {
  // .contextSizeExceeded arrives here.
} catch {
  print(error.localizedDescription) // The usual too-long error arrives here.
}
```

`localizedDescription` holds the API's error message.